The Claude desktop app for Linux is a beta release that brings three parts of Claude into one application: Chat, Cowork, and Claude Code. Cowork is the part meant for longer agentic work. Inside the desktop app, Claude Code offers parallel sessions, visual diff review, an integrated terminal and editor, and live app preview. Linux support carries the beta label, and the app is installed on Ubuntu and Debian.